A owner of a small bakery keeps her books in Zoho Books, and she loses part of each evening scrolling through lists and opening one record after another to find a single figure. She would rather type a question and read the answer.

The Claude marketplace lists Zoho Books at claude.com/marketplace/plugins/zohobooks, under the tagline "Accounting tasks made simple with Claude". According to the listing, connecting Zoho Books to Claude lets a user get answers from their accounting data and handle everyday tasks by saying in the chat what they need. The baker could ask about her sales, expenses, and receivables, or have Claude create and update records for her, without searching through lists or opening each record manually in Zoho Books. The listing page carries an "Add to Claude" button.